# Questions and answers: reading OffDeal's 25%, 60% and 85% eval scores

OffDeal is an AI-native investment bank whose agent, Archie, is built on the Claude Agent SDK. These answers follow Anthropic's case study of the firm.

**What does the eval measure?**
It is an internal benchmark of Archie's accuracy on complex, multi-part M&A (mergers and acquisitions) queries. The queries are executed over real production data, and each test case is judged against actual deal outcomes and human-verified data.

**How much data does a query cover?**
Queries often span 10 million to more than 100 million tokens of deal context. That matches the scale of the work, since one deal can involve more than a hundred million tokens of buyer profiles, past transactions, financial documents and market data. CEO Ori Eldarov located the firm's earlier gap in lack of context and not in model intelligence.

**What moved the score from 25% to 60%?**
Eldarov credited the migration alone. "Just switching to the SDK moved our score on that eval from 25% to 60%," he said, calling it a climb "just from switching a few lines of code."

**What moved it from 60% to 85%?**
Later improvements to MCP (Model Context Protocol) design and to prompting.

**Does 60% mean that 60% of tests passed?**
No. Eldarov noted that it is a composite score across complex qualitative and quantitative rubrics, not a simple pass/fail rate.

**Did reliability change too?**
Yes. Context overflow failures had been a persistent source of broken workflows, and they dropped to zero overnight after the move. "We basically never ran out of tokens after that," Eldarov said. "We just stopped getting that error."